**Q: Our Claude API key spans more than one workspace, so our PHP client adds `anthropic-workspace-id` through a middleware when the header is missing. Does that apply only to plain message calls? And can one call still target a different workspace?**

It applies more widely than plain message calls. In the PHP SDK, a header set by a client middleware (a function registered under `'middleware'` in the client's `requestOptions:`) also goes out on requests from the tool runner and from the Managed Agents methods, so those need no separate setup.

Overriding works as well. Pass `workspaceID:` on an individual call, and that value wins over the middleware's header. In practice the middleware supplies your default workspace, while `workspaceID:` handles the calls that belong to another one.